**Worked example: a feature explainer with Stewdio**

Suppose a product team wants a short animation that explains a new feature. A feature explainer is one of the outputs that the Claude marketplace listing for the Stewdio plugin names, alongside product launch animations, animated UI demos and brand assets. Stewdio is presented there as a way to design and edit motion graphics and visual assets.

*Describe it.* A team member tells Claude what the explainer should show. Describing the piece to Claude is where the Stewdio workflow begins.

*Refine it.* The result then moves to Stewdio's visual editor. If the palette is off, the team changes the colors. If a headline looks wrong, they adjust the typography, and if elements are crowded, they rework the layout. A transition that feels rushed is a matter of animation timing. According to the listing, the editor gives precise control over all four of these properties and more.

*Check it.* The listing says work can be previewed during editing, so the team can see each adjustment as they go.

The plugin's tool names indicate what kinds of objects it handles. For assets there are `create_assets`, `list_assets`, `rename_asset` and `delete_asset`. Files have `create_file`, `list_files`, `rename_file` and `delete_file`. XML is covered by `read_xml`, `write_xml` and `edit_xml`, and comments by `create_comment`, `list_comment_threads` and `resolve_comment_thread`.